The local MCP servers dialog appears during an import into Claude Desktop on third-party (3P) when the export file contains such servers. It lists up to five of them with their commands. Clicking **Add** makes Claude Desktop try to start all the listed servers right away, so a user should click it only after recognizing every command. If a message says a server couldn't start, the user closes it and finishes the import. **Don’t add** lets the rest of the import continue. Servers shown under **Local MCP servers not imported yet** on the last screen come in by importing the same file again.